# Code review: a shell call to Get Artifact Activity

**Change under review:** a reporting script gains a request to the Claude API's Get Artifact Activity endpoint, which returns one UTC day of artifact-creation counts for an organization.

```bash
curl -G https://api.anthropic.com/v1/organizations/analytics/artifacts \
    -H 'anthropic-version: 2026-10-21' \
    -H "Authorization: Bearer $ANTHROPIC_API_KEY" \
    -d 'date=2026-09-01'
```

**Overall shape.** The command matches the documented curl pattern for this endpoint: the `-G` flag, the URL, two headers and one `-d` argument.

**On `-G` and `-d`.** These two belong together. The endpoint is `GET /v1/organizations/analytics/artifacts`, and `date` is a query parameter. Pairing `-G` with `-d 'date=2026-09-01'` makes curl send the date in the query string of a GET request. Please keep `-G` in any later cleanup, even though it looks easy to drop.

**On the `Authorization` line.** The key travels as `Authorization: Bearer $ANTHROPIC_API_KEY`. Before merging, confirm that the key stored in that variable carries the `read:analytics` scope, because this endpoint requires it.

**On the version header.** A teammate asked whether `anthropic-version: 2026-10-21` is mandatory. It is not: `anthropic-version` is an optional header on this endpoint. The documented example does send it with the value `2026-10-21`, so leaving the line in place keeps the script aligned with that example.

**On the hard-coded day.** The literal `2026-09-01` is fine for a first test. When the script starts computing the date, it should produce a UTC day in YYYY-MM-DD format, no earlier than 2026-01-01, and allow for the typical 1-day lag before data is available.

**Verdict:** approved once the key's scope is confirmed.